A growing collection of project or user subagents in Claude Code can be tidied into folders like `agents/research/` and `agents/review/` without changing how any of them is called. Moving a file deeper leaves it discoverable, since Claude Code reads `.claude/agents/` and `~/.claude/agents/` recursively, and the folder never becomes part of the identifier in those locations. What identifies the subagent is a single frontmatter field: `name`.